Why would a carefully chosen effort level stop applying? The developer of a contract-bridge coaching app set one on the stored agent, then tried a different model for a single practice session by supplying only the model's ID.

In Claude Managed Agents (beta, header `anthropic-beta: managed-agents-2026-04-01`), that swap is made with the `agent_with_overrides` form of the session's `agent` field. The agent's own `effort` is not carried over into a `model` override. An override without `effort` runs at that model's default effort level, as this one does:

```json
{
  "type": "agent_with_overrides",
  "id": "agent_abc123",
  "model": "claude-opus-5-6"
}
```

To control the level, the developer writes `model` as an object of the shape `{id, speed?, effort?, inference_geo?}` and states `effort` there. An `effort` placed inside the override is applied to the session, so the desired value has to be repeated even when the stored agent already has one.